The stop sequence before a database swap in self-hosted Claude Managed Agents on Kubernetes has a fixed order. First, stop the dispatcher, the component that manages sandboxes, and end the sandbox pods in each environment. Second, stop the servers. Only then rename the databases. Skipping this shutdown puts data at risk: any session started after the backup can lose its files before you have copied them.